For the `computer_20251124` tool, the outcome on Claude Fable 5.2 varies by platform. Amazon Bedrock is the one place where this earlier computer use tool does not cause a 400 error. On the Claude API, Claude Platform on AWS, Claude Models on Google Cloud and Claude in Microsoft Foundry, the model returns that error, and computer use has to be declared with the toolset `computer_toolset_20260801` instead.